# Questions and answers: packages and imports in the MCP Python SDK (version 2)

**Which library do I use to build an MCP server in Python?**
Use the MCP Python SDK, the official Python library for MCP. Make a new virtual environment on Python 3.11 or later and install it with `pip install "mcp[cli]"`.

**How do I declare a tool?**
Write a Python function, add type hints and a docstring that describes it, and put `@mcp.tool()` on the line above. Here `mcp` is the server object:

```python
from datetime import date
from typing import Any

from mcp.server import MCPServer
from mcp.types import ToolAnnotations

mcp = MCPServer("rooms")

@mcp.tool(annotations=ToolAnnotations(read_only_hint=True))
async def find_available_rooms(
    day: date, hour: int, people: int = 1
) -> dict[str, Any]:
    """Find rooms that are available for one hour and seat enough people."""
```

The rest of the function, not shown, calls a fictional booking API and returns the available rooms.

**Where does `ToolAnnotations` come from?**
It lives in `mcp.types`, as the import above shows. In this example it marks the tool as one that only reads data.

**Where does `ToolError` come from?**
Its path is longer: `from mcp.server.mcpserver.exceptions import ToolError`. Raising it marks a tool's result as failed.

**What can my tools use to call a backend API?**
An HTTP library named `httpx2` comes with the SDK. Create one client near the top of the file and let every tool use it:

```python
import httpx2

api = httpx2.AsyncClient(base_url="https://booking.example.com")
```